Workers' compensation projects tend to slip months behind schedule over a single calculation, according to Anthropic's customer story on DXC Technology. Every later weekly payment to an injured worker is driven by it, and it is both highly regulated and unforgiving, in the account of DXC executive Bill Pieroni. The calculation is pre-injury average weekly earnings, which Pieroni, who holds the title Global AI, Strategy & Growth Executive, called "the number the whole claim rides on."